Three events update the recorded check result and check time of an Amazon S3 bucket used as customer-owned storage in the Enterprise Frontier Safeguards beta. Activation of the bucket is one. Passing Anthropic's check ahead of attachment as `safeguards_storage` is another. The third applies on Claude Platform: a daily check that reaches a result. In the Admin API, the two fields written on these occasions are `healthy` and `last_checked_at`.